**Claude for iOS subscriptions: Apple handles refunds**

Claude for iOS sells its paid plans through the Apple App Store, which means Apple processes the payment. As a result, only Apple can review a refund request for such a plan and issue the refund, and it grants refunds at its own discretion. The Claude Support team can't access App Store charges and can't refund them. Requests go to Apple at reportaproblem.apple.com.